Claude Platform's OpenTelemetry (OTel) support has two producers of trace data. The Anthropic SDK is one, and its output is called SDK tracing. The Claude API is the other, and its output is called API tracing. Neither depends on the other being enabled, so a developer may turn on just one. When both are running, the spans (individual recorded steps) that the SDK emits for a request and the spans that the API emits for it land in one shared trace.